**What `ant` CLI 1.10.0 added**

*Question:* I'm looking for a usage field with details on output tokens, and I also want claude-opus-4-8. Did those land in `ant` together or in different versions?

*Answer:* They landed together. Anthropic's `ant` CLI (anthropics/anthropic-cli) version 1.10.0, released on 2026-05-28, added API support for three things: the claude-opus-4-8 model, mid-conversation system blocks, and the field you are describing, whose exact name is `usage.output_tokens_details`. The previous release, 1.9.0 from 2026-05-19, predates all three. One upgrade to 1.10.0 thus brings the model, the system blocks in the middle of a conversation, and the output token details under `usage`.